A technology journalist is assembling a timeline of Anthropic's 2024 releases. Her notes show a new model and a new feature from the middle of that year, and she has penciled them in as two separate entries with question marks beside the dates.

Both entries belong on the same day. The model was Claude 3.5 Sonnet and the feature was Artifacts, and both became available on June 20, 2024. She can merge her two lines into one or give each the identical date.

The date is recorded in an evaluation answer in the Claude Cookbook guide "Retrieval augmented generation", published July 2, 2024. In that guide's recorded evaluation, the generated answer and the reference answer agreed on June 20, 2024 for both Claude 3.5 Sonnet and Artifacts, and the judge model marked the generated answer correct.